When an agent needs root cause analyses from a Checkly account, two tools carry that phrase in their names. One is `get-error-group-root-cause-analyses`, whose name points to the analyses of an error group, and the other is `get-root-cause-analysis`. Both are among the 24 tools shown on the Claude marketplace page for the "Checkly" plugin (`checkly-mcp`), the listing of Checkly's official MCP (Model Context Protocol) server, Checkly MCP.